**The API handed me a compaction block. Where does it go, and do I keep the old messages underneath it?**

It goes first, and the old messages go away. With on-demand compaction, the Claude API writes the summary of older turns and returns it as a compaction block. Make that block the start of `messages`, remove the messages it summarizes, and follow it with the recent turns you're keeping.

On models with preserved thinking, such as Claude Opus 5.6, this is the trimming method that lets those recent turns keep their thinking. That outcome depends on meeting on-demand compaction's conditions for kept thinking, so check them before relying on it. A summary written by your own code works differently: it leaves the kept turns' thinking invalid.